**Three runs stall at the same moment**

Several workflow runs in one Claude Managed Agents session (beta) can pause together even if just one of them was spending heavily. A workflow run executes an agent-written program that runs many agents, and all runs draw on one shared amount. Once it is used up, every open run pauses, although requests already in progress complete. A run with 8 threads working can therefore finish up to 8 requests past the line. That shared amount is the session's budget.